The environment key, stored in `ANTHROPIC_ENVIRONMENT_KEY`, is accepted by a self-hosted Claude Managed Agents server for every session in its environment. That scope is wider than a production session's container needs, since the container serves exactly one session. Never pass the variable into such a container. The credential that belongs there is the work item's secret: the server accepts it for the one session that the container runs and for no other session.